**Reading `email_verified` correctly at sign-in**

`email_verified` doesn't behave like an ordinary boolean in ID tokens from signing in with Claude, a Beta Service. The claim, which needs the `email` scope, either has the value `true` or isn't in the token at all. A value of `false` is never sent. At sign-in, an app handles the absent case as an unverified address, so the check to write is whether the claim is present and `true`.